Having edited his Claude Code settings file late at night, hobbyist programmer Emeka suspects he left a mistake in it. He wants a report on what is wrong, with nothing changed on his machine and no conversation opened.

He runs this from the terminal:

```bash
claude doctor
```

`claude doctor` prints read-only installation and settings diagnostics for Claude Code without starting a session. The report includes install health, settings-file validation errors, and Remote Control eligibility, so it covers the settings check he is after.

Since the command is read-only, it doesn't repair anything. If Emeka decides that he wants help with the repair, he starts a session with `claude` and runs `/doctor` inside it. That in-session command is the setup checkup that can also apply fixes.